**I'm tired of typing `--plugin-dir` every single time I open Claude Code to work on my plugin. Is there a way to have it just always be there?**

Scaffold the plugin with `claude plugin init`, run from your shell:

```bash
claude plugin init my-tool
```

This writes a starter plugin to `~/.claude/skills/my-tool/`, inside your personal skills directory. It contains the manifest, `.claude-plugin/plugin.json`, and a root `SKILL.md`. The command prints:

```
✔ Created plugin "my-tool" at ~/.claude/skills/my-tool
It will auto-load next session as my-tool@skills-dir. Run /reload-plugins to load it now.
```

From the next session on, Claude Code loads it by itself under the ID `my-tool@skills-dir`. To use it in a session that's already running, run `/reload-plugins` there. Automatic loading doesn't happen if your administrator has blocked skills-directory plugins, meaning plugins that live under `~/.claude/skills/`.